Two days are set aside at a solar-installation company to let its permit-tracking agent reach a vendor's MCP server without a stored secret. The developer wants a checklist so the time isn't spent waiting on someone else.

The feature is workload authorization grants (WAG) in Claude Managed Agents, in beta on the Claude API. Four things must be in place first:

* **Organization access.** The beta is available by request, at claude.com/form/workload-authorization-grants.
* **A compatible server.** The MCP server must support WAG, and the vendor's documentation is where to confirm that.
* **An agent that uses it.** The permit-tracking agent has to declare that MCP server.
* **Permission.** The developer must be allowed to create vaults and credentials in the workspace where the agents run.

With all four confirmed, the developer can create a vault and add the `wag` credential.